**Weak and strong output in crm-autopilot's standing mode: a comparison**

Anthropic's small-business plugin gives its crm-autopilot skill a standing mode, a scheduled sweep of mail, meetings and call transcripts. The skill's guidance to Claude sets several weak habits against preferred ones.

| Output | What the skill rejects | What it asks for |
|---|---|---|
| Customer objection | "Had concerns about implementation" | "It's not the price, it's that we'd have to shut down the floor for two days" |
| Deal that has gone quiet | Just flagging it | A drafted next touch |
| Follow-up wording | "Following up on our conversation" | "You were going to check with Priya on the changeover timing — any word?" |
| Report opening | A list of everything logged | A "Needs you" section |

Objections are quoted verbatim because the exact words name a specific problem the owner can solve, and a paraphrase loses it.

Drafts beat flags because a flag creates work while a draft removes it. The generic opener converts poorly, so each draft is grounded in the last exchange, what was promised and what was left open. It follows the shared voice profile in order to sound like the owner, and it waits for approval.

A report that opens with the full log reads as noise and trains the owner to skip it. After "Needs you" come "Logged automatically", "Proposed field updates" and "No next step set", in that order.

Call summaries run three to five lines. The transcript remains available, but the summary is what gets read, so its contents should either change what the owner does next or explain why the deal might not close.